Member removal on a Claude Team or Enterprise plan has three effects. The person loses access to the organization immediately. The seat they occupied becomes available to assign to another user. Their account history is maintained if they are re-added later with the same email address. Removal does not automatically reduce the plan's total seat count, even though the seat is now free.